**How do I price a small eval before running it? I want to try three cheaper Claude API configurations.**

Multiply inputs × configs × baseline cost per task. A minimal eval, the cheapest thing that clears a tradeoff lever such as effort or model choice, uses about 20-30 real requests pulled from production logs or written by hand. Freeze them so that every configuration runs the identical set.

As an illustration, 25 inputs × 3 configs × a baseline of $0.04 per task comes to $3.00 for one pass. Repeated trials raise the total, which is why an effort sweep adds up: it is several configurations at several trials each. This is real API spend, so get the estimate approved before running.